Per-group connector usage can add up to more than the organization's total. A member who held two RBAC (role-based access control) groups during the same UTC day is attributed to both, so the rows overlap instead of dividing users exclusively. This happens when results are grouped by `rbac_group_id` through `group_by[]` on Get Connector Usage (`GET /v1/organizations/analytics/connectors`), the beta Claude API endpoint available to Claude Enterprise organizations with a `read:analytics` key.